**Whom at Google do I contact to get our project into the EFS Preview?**

*I assumed it would be a Google support ticket, since it's their cloud.*

The request goes through Anthropic. After you turn the project on for Enterprise Frontier Safeguards (EFS, in beta) in Anthropic's Verification Portal, ask your Anthropic account team, and they have Google enroll the project.

Hold the remaining work for Claude Models on Google Cloud (Google managed) until that team confirms the enrollment. Then turn on the `aiplatform.googleapis.com` service and enable the models you plan to use in Model Garden. One more pause follows: let 15 minutes pass before you send any request.